# Worked example: a slow route through a bastion in Claude Desktop

A team uses Claude Desktop on Linux to open SSH remote sessions on a host called `buildbox`. The host sits behind a bastion, an intermediate machine named `bastion`. The devices use the Linux default, the device's OpenSSH client, and each user's key has a passphrase.

**Before the first connection.** With the OpenSSH client, host keys are checked by OpenSSH itself. The administrator therefore distributes the host keys to the devices so that each key is on record in advance. A host certificate authority would serve the same purpose.

**The route.** Each user's `~/.ssh/config` gets this entry:

```
Host buildbox
    ProxyJump bastion
```

`ProxyJump` is available because the OpenSSH client makes the connection. The app's built-in SSH client would need a `ProxyCommand` instead.

**The sign-in.** Once the host's key is verified, Claude Desktop asks for the passphrase of the identity file. Under the built-in client the file would be skipped, and the user would have to load the key into the SSH agent or use an unencrypted key.

**The timeout.** Some users find that the connection times out while they type. The default limit is 30 seconds. With the OpenSSH client, a route through a jump host or a `ProxyCommand` can get more time, but here that isn't enough. When a route is always slow, or times out while the user types or approves a sign-in, the fix is a `ConnectTimeout` in the host's entry that leaves enough time. The team picks 90:

```
Host buildbox
    ProxyJump bastion
    ConnectTimeout 90
```